# Troubleshooting: 403 `requires data sharing` in Claude Code on Agent Platform

**Symptom.** Claude Code is configured for Google Cloud's Agent Platform (formerly Vertex AI), and requests to Claude Opus 5.6 come back with a 403 error that says the model `requires data sharing`.

**Cause.** Claude Opus 5.6 is the default Opus model, and it is a Covered Model. You must share its prompts and responses with Anthropic unless Anthropic or Google has confirmed that your project can use it with zero data retention. Whatever is shared is retained for at least 30 days. When a project has no such confirmation, Agent Platform refuses requests to Opus 5.6 until data sharing is on.

**Fix 1: turn on data sharing.** Go to Google's list of Claude on Google Cloud models at https://docs.cloud.google.com/gemini/platform/models/partner-models/claude, open the Claude Opus 5.6 page, and follow its data sharing step. Repeat the step for each location you use.

**Fix 2: switch to Claude Opus 5.5.** This is the route if you need zero data retention, but changing the model is the last step of a confirmation procedure. Opus 5.5 requests can be stored while data sharing or the **Enable advanced AI capabilities** setting is on for that model in your project. Set the model only after your Anthropic account team confirms that zero data retention is in effect.

**A separate step: model access.** Requesting a model is different from turning on data sharing. To request one, search for "Claude" in Model Garden (https://console.cloud.google.com/vertex-ai/model-garden) and ask for the models you want. Approval may take 24-48 hours.